Running `claude` from a terminal, including the integrated terminal of an IDE, is the way around one limit on unprompted critical-path removals in `bypassPermissions` mode. Claude Code sessions run by the Desktop app or the VS Code extension's chat panel continue to prompt for or deny those removals as usual, and in both places `CLAUDE_CODE_EVEN_MORE_DANGEROUSLY_SKIP_PERMISSIONS` has no effect. That variable, supported from v2.1.311, gives up a safety prompt for destructive deletes and is intended solely for isolated environments whose contents can be lost.